Newcomers to AI may wonder what is really happening while an AI seems to be "thinking" after a message is sent, whether its answers deserve trust, and what it knows about them. Claude Academy has an entry for each question: the video "What happens when you talk to AI?", then "Can you trust what AI tells you?" and "What does AI know about me?". All three sit in "Learning the basics," a part of the "How AI works" collection.